An MCP connector in Anthropic's Claude for Legal lets Claude read from the user's data and, where scoped, write to it. Two connectors are used by all plugins: Slack (read channels, search, send messages and canvases) and Google Drive (read docs, sheets and slides; fetch by link). Connectors marked "customer subscription" need the customer's own account and API key. They are configured in each plugin's `.mcp.json` or, in a Claude Code setup, via:

```
claude mcp
```